**Does Claude Code monitoring cover an app built on the Claude API?**

Tomasz maintains two things at a travel startup: the developers' Claude Code setup and a booking assistant that calls the Claude API. He has already set `CLAUDE_CODE_ENABLE_TELEMETRY=1` and the exporter variables for the developers, and he wonders whether the same instructions also apply to the booking assistant.

They are separate topics. The Claude Code OpenTelemetry (OTel) setup tracks Claude Code itself: its usage, costs, and tool activity across an organization. Anthropic covers the Claude API and Managed Agents in a different guide, titled "OpenTelemetry for the Claude API."

Tomasz therefore keeps the Claude Code variables for his developers' coding sessions and turns to "OpenTelemetry for the Claude API" for the booking assistant. The same guide is where he would look if the team moved the assistant to Managed Agents.